**The five source tiers of customer-research, compared**

Anthropic's customer-support plugin includes a skill called customer-research, which sorts the places Claude searches into five tiers. Claude is told to work through them systematically, to adapt to whichever tools are connected, and to cross-reference across sources instead of stopping at the first result.

| Tier | Name | Contents |
|---|---|---|
| 1 | Official internal sources (highest confidence) | Knowledge base, if connected: product docs, runbooks, FAQs, policy documents. Cloud storage: internal documents, specs, guides, past research. Internal-facing product roadmap: feature timelines, priorities. |
| 2 | Organizational context | CRM notes: account notes, activity history, previous answers, opportunity details. Support platform, if connected: previous resolutions, known issues, workarounds. Meeting notes: previous discussions, decisions, commitments. |
| 3 | Team communications | Chat channels, email correspondence, and calendar notes such as meeting agendas and post-meeting notes. |
| 4 | External sources | Web search for official documentation, blog posts and community forums. Public knowledge bases, help centers and release notes. Third-party documentation from integration partners and complementary tools. |
| 5 | Inferred or analogical | How similar questions were handled before, what worked for comparable accounts, and general best practices such as industry standards and norms. |

Some names look alike across tiers. The connected knowledge base in Tier 1 holds official internal material, whereas public knowledge bases belong to Tier 4. Meeting notes are organizational context in Tier 2, while the agendas and post-meeting notes found in calendar notes count as Tier 3. Tier 5 differs from the others in having a condition on its use: it is for cases where direct sources don't yield answers.